**Having a `commands/` folder and a `commands` key at once**

When a Claude Code plugin contains a default folder and the manifest sets the key that replaces it, only the paths from the manifest get loaded. Naming a file within the default folder, as `"commands": ["./commands/deploy.md"]` does, keeps Claude Code quiet about it. Otherwise the unused folder is flagged in both `/plugin` and `claude plugin list` with this text:

```
Default <folder>/ folder is ignored because the manifest sets "<key>"
```